Five minutes is the window in which an in-progress sign-in can still complete after a Claude Enterprise member is signed out, and one can also complete while the call is running. A later sign-in visible in the Activity Feed or the audit log export is the signal to repeat the call. Those records omit sign-ins to apps like Claude Code, so for a person who was signing in to such an app, wait 5 minutes and repeat it. The call in question is the Admin API's beta request `POST /v1/organizations/users/{user_id}/sign_out`.